**Inference hooks server was failing for a while. Now it gets no normal traffic. Why?**

Most likely the circuit breaker tripped. In Inference hooks for Claude Enterprise, Anthropic sends governed requests to your AI security server for an allow or deny verdict. When webhook failures attributable to that server are sustained, a breaker trips and enforcement stops. Webhook failures include timeouts, non-200 statuses, unparseable or oversized bodies, and an unreachable endpoint.

From that point Anthropic stops contacting your server for verdicts. Every request is handled by your organization's failure handling setting, which determines whether requests are blocked or proceed without inspection. To confirm the trip, look in the Activity Feed for an `inference_hooks_circuit_breaker_tripped` activity.